React components, hooks and pages are drawn with the fill #dbeafe, labeled blue-100, when an architecture diagram follows the light-theme palette in the Playground plugin's code-map template. That template, `code-map.md` in Anthropic's anthropics/claude-plugins-official repository, describes interactive HTML playgrounds that show a codebase as colored nodes grouped into layers. The layer that holds these React parts and takes the blue-100 fill is named Client/UI.